**File layout of the email agent demo's UI State system**

`agent/custom_scripts/`, `client/components/custom/` and `ccsdk/` hold the UI State and Components System of the email agent demo (anthropics/claude-agent-sdk-demos). The first contains state templates, actions, listeners, component metadata and logs. Its `components/` folder is for metadata, not React code. The second holds React components and their registry, and the third holds the backend managers.

```
agent/custom_scripts/
├── ui-states/        # UI state templates
├── components/       # Component metadata
├── actions/          # Actions that update UI state
├── listeners/        # e.g. task-extractor-listener.ts
└── .logs/ui-states/  # State update logs
client/components/custom/   # ComponentRegistry.ts, TaskBoard.tsx
ccsdk/                      # ui-state-manager.ts, component-manager.ts
```